The `YYYY-MM-DD` suffix in a Claude API beta feature name indicates when that beta was released. Beta names, which enable experimental features through the `anthropic-beta` header, typically take the form `feature-name-YYYY-MM-DD`. Reading `context-management-2025-06-27` by this convention, the context editing beta has a release date of June 27, 2025. The suffix is part of the name and is sent along with the rest of it.